Silence in the event stream doesn't prove that the agent wrote nothing. In Claude Managed Agents with async tools (beta, header `managed-agents-2026-04-01`), words that share a response with a script or a wait can go without an `agent.message` event. When a user wants to know where things stand and scripts are still open, the practical step is to message the agent and ask it to report, which makes a report more likely.